Two questions for `claude-opus-5-6` can travel to the Claude API in one asynchronous submission, each labeled with a `custom_id` of the developer's choosing and carrying its own Messages API parameters under `params`. What comes back is a batch object whose `id` and `processing_status` can be read. In the Anthropic Python SDK, the Message Batches API call for this is `client.messages.batches.create`.

```python
import anthropic
from anthropic.types.message_create_params import MessageCreateParamsNonStreaming
from anthropic.types.messages.batch_create_params import Request

client = anthropic.Anthropic()
questions = ["Explain quantum computing basics", "Explain how tides work"]

batch = client.messages.batches.create(
    requests=[
        Request(
            custom_id=f"question-{i}",
            params=MessageCreateParamsNonStreaming(
                model="claude-opus-5-6",
                max_tokens=16000,
                messages=[{"role": "user", "content": q}]
            )
        )
        for i, q in enumerate(questions)
    ]
)
print(batch.id, batch.processing_status)
```